**Q: Choosing between AWS and Google Cloud for Claude. Does per-workspace access to uploaded files behave identically on both?**

It doesn't. On both platforms the cloud provider's IAM (identity and access management) controls workspace access, and that determines who reaches files stored with the Files API. The granularity is different.

Claude Platform on AWS works at the workspace level: an IAM policy can name a workspace to grant or deny access to it.

Claude Models on Google Cloud (Anthropic managed) works at the project level: an IAM role applies to every workspace in the Google Cloud project. Several workspaces inside one project therefore don't limit who can read, use or manage their resources.

Read the guidance on access on cloud platforms before you depend on workspaces to separate tenants on either one.